Tomás placed his code in `hooks/register.js` inside a Claude Code mod, then wrote the path to it starting from the plugin's top folder. That is the wrong starting point. In a mod, `hooks/hooks.json` holds a `modules` key, an array with one path to the hooks module (the mod's entry point), and the path is relative to `hooks.json` itself. Since both files live in `hooks/`, the correct contents are:

```json
{
  "modules": ["./register.js"]
}
```

The array carries a single path, so Tomás points it at one entry file. He also has some settings hooks he wants to ship with the plugin and wondered whether they need a separate file. They don't: the same `hooks/hooks.json` can hold settings hooks under a `hooks` key alongside `modules`.